A yoga studio owner has Mailchimp connected and has just approved a set of emails for members who went quiet. She asks whether the emails will start going out tonight. Under the outreach-composer skill in Anthropic's small-business plugin, they will not, because the skill treats Mailchimp as "a drafting destination, not a send route."

When Mailchimp is connected, an approved sequence can be saved into it as campaign content for the owner to schedule there. The skill states that this route cannot send: nothing it puts into Mailchimp goes out on its own. To reach her members, the studio owner opens Mailchimp, schedules the saved content, and presses send herself.